# Which MCP Apps reference fits your question

MCP Apps is the Model Context Protocol (MCP) extension for building interactive UI applications. Three references cover it, and each serves a different kind of reader.

**You are writing an app and need details on a method.** Use the MCP Apps API documentation at https://apps.extensions.modelcontextprotocol.io/api/. It is the full SDK reference with API details. A TypeScript UI built with the `App` class from `@modelcontextprotocol/ext-apps` uses `app.connect()`, `app.ontoolresult` and `app.callServerTool()` for its basic work. The class has further methods for logging, opening URLs and updating the model's context with structured data from the app, and the API documentation is the place to look them up.

**You want to read working code.** Go to the GitHub repository `modelcontextprotocol/ext-apps` at https://github.com/modelcontextprotocol/ext-apps. It contains the source code, the examples and the issue tracker. You can fetch a local copy with:

```bash
git clone https://github.com/modelcontextprotocol/ext-apps.git
```

**You are implementing the extension.** Read the technical specification, which is written for implementers. It is stored in the same repository under `specification/2026-01-26/apps.mdx` and can be opened directly at https://github.com/modelcontextprotocol/ext-apps/blob/main/specification/2026-01-26/apps.mdx.

| Need | Reference |
| - | - |
| SDK and API details | API documentation site |
| Source code, examples, issue tracker | `modelcontextprotocol/ext-apps` on GitHub |
| Technical specification for implementers | `specification/2026-01-26/apps.mdx` in that repository |

Two of the three references share a location, since the specification sits inside the GitHub repository. The SDK reference has its own address under `apps.extensions.modelcontextprotocol.io`.